A real estate agent heard that pressing Caps Lock on a Mac lets you talk to Claude. She tries it, and all she gets is capital letters. Nothing is broken. Voice dictation belongs to quick entry, the Claude Desktop feature for reaching Claude from any app, and its shortcut is optional and disabled by default because it takes over the Caps Lock key.

To turn it on, she checks the box for **Turn on shortcut** in the voice dictation prompt and clicks "Continue." From then on, one press of Caps Lock starts dictation and a second press ends it. Dictation requires macOS 14 or later. If she misses having Caps Lock for typing, she can change or disable the shortcut in **Settings > Desktop app** (**Settings > System**, under **This computer**, in the older Settings layout).